Halfway through setting up team-based Claude access for a hotel chain, Sofia notices an option that assigns people's roles from their identity provider groups. Her company has never used it, but it looks like a shortcut.

She should leave it off. The setting is group mappings, and Claude Enterprise offers two paths for migrating members to the "Custom" role depending on whether it is already in use. Organizations that already enabled group mappings for role assignment migrate through them in Organization settings > Organization and access. All other organizations use the bulk assignment tool in Organization settings > Members.

Sofia's organization belongs on the bulk assignment path. An organization that hasn't enabled group mappings should not enable them during role-based access control (RBAC) setup, because turning them on without first assigning all members to mapped groups can cause members to lose access to the organization itself.